# How Custom Data Retention Works on the Claude Enterprise Plan

An organization on the Claude Enterprise plan accumulates two kinds of stored material as its members work: chats, which are conversations with Claude, and projects, which hold chats together with a project knowledge base. Custom data retention controls let the organization manage how long Claude stores both kinds. Until someone sets a custom retention period, Claude keeps the data indefinitely, because indefinite retention is the default.

A retention period is the length of time that data is kept before deletion. Its starting point is the last observed activity, which is defined differently for chats and for projects.

For a chat, the period begins at the time of the last message in the conversation. A conversation opened in January that received its most recent message in April is therefore measured from April.

For a project, the period begins at the time the project was last updated. Creating a chat in the project counts as an update, and so does modifying the project knowledge base. A project that was set up long ago but had its knowledge base changed last week has a retention period that started last week.

An organization can have a custom period for chats and a custom period for projects, so a rule of precedence applies. The custom retention period set for projects supersedes the custom retention period set for any chats. An owner who wants to predict how long material will last on the Enterprise plan should read the project setting first, since it takes priority over the chat setting.